**Runbook: supplying a Vault secret ID through the server Helm chart**

Scope: a self-hosted Claude Managed Agents server, installed with the server Helm chart, that stores vault credential secrets in HashiCorp Vault. The login method is `approle`, which also suits Docker Compose and plain hosts. It needs a role ID in the settings and a secret ID in a file that the server can read.

**Step 1: Grant access in Vault.** Take `hashicorp-vault-policy.hcl` from the `iam/` directory of the release archive. Replace its placeholders and attach the policy to the identity that the server runs as. The server should have one identity, limited to its name prefix.

**Step 2: Store the secret ID.** Create a Kubernetes Secret in the server's namespace, with the secret ID under a key named `secret-id`.

**Step 3: Tell the chart about the Secret.** Put its name in `server.extensionFiles.secretName`. The chart turns every key of the Secret into a file in `/run/cma-server/extension-files/`.

**Step 4: Point the settings at the file.**

```yaml
secret_store:
  type: hashicorp_vault
  address: https://vault.internal:8200
  prefix: cma-server/prod/
  approle:
    role_id: <role-id>
    secret_id_file: /run/cma-server/extension-files/secret-id
```

**Step 5: Check the result.** Run `cma-server validate-store -config /etc/cma-server/config.yaml` as a Job under the server's service account, because the check has to run where the server runs, with its environment. The equivalent on a host is `./cma-server validate-store -config /etc/cma-server/config.yaml`. With Docker Compose, it runs through `docker compose exec cma-server` with the binary at `/opt/cma-server/bin/linux_amd64/cma-server`, or under `linux_arm64` on Arm.

**If your Vault uses another login method.** For a method other than `approle` or `kubernetes`, replace the `approle` block with `token_file`, such as `token_file: /run/vault/token`. Run Vault Agent next to the server and have it write its token to that file. Keep only one login method in the block.